The projects endpoints of the Claude Compliance API sit under the path `/v1/compliance/apps/projects`. A GET request to that base path is the List projects operation. It returns project metadata and offers filtering capabilities. Results come back in chronological order, time ascending, sorted by each project's `created_at` creation timestamp, so the oldest projects appear first.

```
GET /v1/compliance/apps/projects
```